Zoho Analytics is a plugin listed in the Claude marketplace. Its listing describes it as a way to turn natural language into data insights. According to that listing, a person using the plugin can do three things with Zoho Analytics: analyze BI (business intelligence) data, visualize trends, and answer complex business questions.